The content of a `tool_result` block, which returns a tool's output to Claude on the Claude API, can cause trouble when it also carries the developer's own instructions. Two symptoms follow from that placement: Claude refuses to act on the tool result, or Claude asks the user to confirm instructions that came from it. Both trace back to Claude's training, which treats instructions in tool results as potentially untrusted third-party content.